**Code review: stop reason handling in a Python Claude tool client**

The submitted function calls the Claude Messages API through the Python SDK with a `tools` list that uses strict tools. `execute_tool` is the author's own helper.

```python
response = client.messages.create(
    model="claude-opus-5-6",
    max_tokens=1024,
    messages=messages,
    tools=tools,
)

if response.stop_reason == "max_tokens":
    if response.content[-1].type == "tool_use":
        response = client.messages.create(
            model="claude-opus-5-6",
            max_tokens=4096,
            messages=messages,
            tools=tools,
        )

if response.stop_reason == "tool_use":
    for block in response.content:
        if block.type == "tool_use":
            result = execute_tool(block.name, block.input)
```

**The inner condition must go.** Resending identical `messages` and `tools` with a larger limit is the correct way to recover a tool call that was cut off. Testing `response.content[-1].type` first, however, is the pattern for requests without strict tools. With strict tools the truncated call may not appear in the response at all, so any `max_tokens` stop should trigger the retry.

**The result is never returned.** The loop correctly treats `tool_use` as a request for the application to run something, and it reads `block.name` and `block.input` properly. It then drops `result`. Claude needs that value sent back before it can produce a final response.

**Resumable Messages would break an assumption.** The loop only inspects the newest response. If this client later enables Resumable Messages, a beta feature in which a turn can span several requests, the calls behind a `tool_use` stop can sit in earlier responses of that turn.

**Consider replacing the manual loop.** The tool runner already executes tools, formats results and manages the conversation, and it is the recommended choice for most tool use implementations.